**`complianceReviewCases.*` and `complianceReviewNotices.list`, route by route**

`complianceReviewCases.list`, `complianceReviewCases.get` and `complianceReviewNotices.list` are read permissions for the Safety Cases API on Claude Models on Google Cloud (Anthropic managed). In that order, they authorize:

```
GET /v1/compliance/review/cases
GET /v1/compliance/review/cases/{id}
GET /v1/compliance/review/notices
```

`complianceReviewCases.update` differs from them. It authorizes `POST /v1/compliance/review/cases/{id}/respond`, the sole write among the compliance routes, and a response sent there closes the Safety Case. All of these permissions come with `roles/claude.admin` and with no other predefined role.